**Surely the account-standing drop only hits the big models. Is Claude Haiku 5.5 exempt?**

Claude Haiku 5.5 is covered too. The API can drop a thinking block (reasoning returned from an earlier turn) when another account produced it and that account is no longer in good standing. The rule applies to requests to these models:

- Claude Haiku 5.5
- Claude Sonnet 5.5 and Claude Sonnet 5.6
- Claude Opus 5, Claude Opus 5.5, and Claude Opus 5.6
- Claude Fable and Claude Mythos models

On any of them, the request doesn't fail because of the drop. The model responds without the reasoning that the dropped block contained.